Automation Anywhere Code, a plugin in the Claude marketplace for building Automation Anywhere solutions, includes four hooks, each running at a particular moment. `PreToolUse` runs before a tool call, `SessionStart` runs when a session starts, `Stop` runs when Claude finishes responding, and `UserPromptSubmit` runs when a prompt is submitted.